**Is a cheaper agent worth one more wrong answer?**

An operations lead named Tomás runs a warranty-review agent on the Claude API. A teammate's tweak cuts the bill noticeably, but the agent now gets one test case wrong, and Tomás must decide whether to ship it.

The approach in the Claude Cookbook guide "Cost Optimization on the Claude API" (August 9, 2026) is to fix a quality bar from the baseline eval and hold it while cost falls. Its insurance-claims agent scored 10/10 at about $0.29 per task before optimization. Savings matter at volume: at a million claims a year, each cent off cost per task saves about $10K annually. Mislabeled insurance claims, however, cost more than the inference savings, so the bar there stayed at near-100% accuracy. An optimization had to come in below about $0.29 per task with all 10 eval cases still correct. Tomás weighs his own error costs and sets his bar before judging the tweak.